Starting the TypeScript MCP server for Claude Managed Agents (anthropics/claude-quickstarts) depends on the client, and the project is run with Bun. For claude.ai, the command is:

```
bun run http
```

Users of Claude Desktop or Claude Code start it instead with:

```
bun run stdio
```

To check the TypeScript types, the project provides a third command:

```
bun run typecheck
```